**Catching trace mistakes after editing an eval runner**

A developer who has changed how an eval runner writes its traces may want to know whether the format is still right, with no need for a rendered HTML page. The claude-api skill's `/claude-api hillclimb` tooling covers this case when the full viewer is on disk. Adding `--check` after the flow makes `build-report.mjs` skip rendering and flag the common trace-format errors.

```bash
bun shared/evals/report/build-report.mjs <flow> --check
```